To learn when a generic can be approved, Claude records the exclusivity expiration date of the Reference Listed Drug (RLD) as shown in the Orange Book. The same lookup supplies patent numbers and their expiration dates, the therapeutic equivalence (TE) code, the dosage form and route, the name and strength of each active ingredient, and the drug name with its NDA number. These items make up the extraction list for generic drugs in the ANDA (abbreviated new drug application) research track of the clinical-trial-protocol skill, found in the anthropics/healthcare GitHub repository from Anthropic.